For an esports tournament platform, a TypeScript developer is assembling an ops page with several tabs: people, keys, throughput limits, machine identities and encryption keys. He guessed property names from the REST paths, with underscores, and wrote his own page counter.

All of those tabs draw on the Admin API, which manages an Anthropic organization on Claude Platform. The TypeScript SDK names its sub-resources under `client.beta.organization` in camelCase: `apiKeys` for API keys, `rateLimits` for rate limit reports, `serviceAccounts` for service accounts, and `externalKeys` for customer-managed encryption keys (CMEK). The page counter is unneeded, since `for await` over a list call fetches further pages automatically:

```typescript
for await (const user of client.beta.organization.users.list({ limit: 10 })) {
  // render one row per member
}
```

One tab needs a different credential. Service account endpoints reject API keys and require an `org:admin` OAuth token, read from `ANTHROPIC_AUTH_TOKEN`.